**Q: I'd expect auto-generating pull requests from customer feedback to speed up releases. Did it for Asana?**

It did not. When Asana ran automated coding loops on its own product, cycle times and releases slipped, because the cycles were getting bloated by automatically generated changes. The loop works by gathering customer feedback from various channels, synthesizing it, and triggering coding agents to turn it into pull requests (PRs). Anthropic's September 29, 2026 article on Asana quotes Chief Product Officer Arnab Bose on the cause: "Code generation is now no longer the bottleneck," he said. "The bottleneck is around planning, decision-making, and refinement."